Testing a hiking-guide app, a developer logs timestamps for a tool that receives a long trail description. The log shows silence, then the description only after Claude has finished it. Streaming is enabled, so the gap looks like a bug.

It is the default behavior of the Claude API. In buffered streaming, the API buffers and validates each parameter value before sending it back, so nothing of a large parameter arrives until Claude has finished generating it.

Setting `eager_input_streaming` to `true` on the tool switches it to fine-grained tool streaming, and the log changes in two ways. Fragments flow from the moment Claude starts the parameter. They are also typically longer, with fewer mid-word breaks. Because validation is skipped in this mode, the joined fragments may be partial or invalid JSON, and the parse needs a guard.